A QA engineer wrote a Claude Code hook that prints the complete test report after each change. On small runs the entire report reaches Claude's context. On big runs only the beginning shows up along with a file path, and she suspects a bug in her script.

Her script is fine. Claude Code 2.1.89, released April 1, 2026, changed the handling of long hook output. Anything over 10,000 characters is saved to disk, and what gets provided is the file path plus a preview of 2,000 characters, where previously the output was injected directly into context.

The full report still exists at that path. If she wants the results delivered inline, she can trim the hook's output to 10,000 characters or fewer, for example by printing only the failures.